**Defining the arguments that Claude generates for your tool**

For Claude to write `{"ticker": "^GSPC"}` as the `input` of a `tool_use` block, it needs to know what shape your tool accepts. You state that shape in JSON Schema, draft 2020-12:

```json
{
  "type": "object",
  "properties": {
    "ticker": {
      "type": "string",
      "description": "The stock ticker symbol, e.g. AAPL for Apple Inc."
    }
  },
  "required": ["ticker"]
}
```

`type` has to be `"object"`, while `properties` and the string array `required` may be omitted. In the Claude Messages API, this schema goes in the `input_schema` field, which every custom tool definition must include.